A single Word document is all that a user should receive at the end of the initiating-coverage skill's five-task equity research workflow step for report assembly. Separate executive summaries, "highlights" write-ups and additional files are excluded from the delivery. The file name follows the pattern `[Company]_Initiation_Report_[Date].docx`. This delivery rule is set for Task 5, Report Assembly, in the anthropics/financial-services repository.